**What does `agent_id` refer to in Claude Code's TeammateIdle hook input? And why is it sometimes not there?**

`agent_id` is one of the common hook input fields. On `TeammateIdle`, the event that runs when an agent team teammate has finished its turn and is about to stop working, it identifies the in-process teammate that is going idle.

There are two reasons you might not see it. It requires Claude Code v2.1.290 or later, so check your version first. Even on a supported version the field may be absent, which means your script should not assume it exists. The same input also includes `teammate_name`, the name of the teammate about to go idle, which you can read when `agent_id` is missing.